Claude Models on Google Cloud (Anthropic managed) is an offering whose availability Anthropic announced in its changelog on claude.com. The entry carried the title "Claude Models on Google Cloud is now available" and was filed under the Engineering department for API accounts. Anthropic described the offering there as the Claude API, which Anthropic runs and which a customer reaches through a Google Cloud project.